"Claude on AWS" appears as a single line in the architecture plan for a construction scheduling tool. The tool has two parts that work in Spanish and Portuguese: a short daily briefing built on the Messages API, and a planning agent meant for Managed Agents.

That single line hides three offerings, and they differ in the APIs listed for Claude's multilingual support. Claude Platform on AWS lists both the Messages API and Managed Agents as Available for all models. Amazon Bedrock and Amazon Bedrock (bedrock-runtime) each list only the Messages API, also for all models.

For the daily briefing, any of the three AWS offerings fits. The planning agent narrows the choice, since Claude Platform on AWS is the only one of the three with Managed Agents listed. The plan should name Claude Platform on AWS if both parts are to run on the same offering.